An administrator at a logistics firm had set how many days chats are kept and left it at that. In mid-November she noticed that some new conversations weren't being cleared on the schedule she had chosen.

The explanation is a breaking change for third-party (3P) deployments in Claude Desktop v4.16336.0 (2026-11-03). Her configuration never set `desktopHome`, and the release made an unset `desktopHome` read as `standard` at launches after 12:00 PM PT on November 10, 2026. That applies even where `chatSessionRetentionDays` is set.

New conversations that are Cowork tasks are deleted according to `coworkSessionRetentionDays`, not `chatSessionRetentionDays`. Her single setting therefore did not govern them. The fix is to set both `chatSessionRetentionDays` and `coworkSessionRetentionDays`, so that chats and Cowork tasks each have a retention period.